**MCP Inspector: running the full authorization flow**

The MCP Inspector tests an OAuth-protected Model Context Protocol (MCP) server end to end. It requires Node.js 22.23.4+, 24.22.1+, or 26.12.1+. This command runs the login flow and then calls the `add` tool with `a=2` and `b=3`:

```bash
npx @modelcontextprotocol/inspector --cli http://localhost:3000/mcp --transport http \
  --protocol-era modern \
  --client-metadata-url https://app.example.com/oauth/client-metadata.json \
  --method tools/call --tool-name add --tool-arg a=2 b=3
```

The `--protocol-era modern` flag makes the Inspector speak the 2026-07-28 protocol. The `--client-metadata-url` value points to a client metadata document that you host.